**Our repo is set to Manual. Can PR Steward still start automatically on my PRs?**

*I'm new to the team. Someone configured the repository so PR Steward waits to be asked, but I'd like it on everything I open without tagging it each time.*

It can. Go to **PR Steward** in **Settings > Code** on claude.ai and select **Act on its own**. PR Steward, the agent that works on GitHub pull requests you open, then starts on each eligible pull request of yours. That includes repositories that an Owner or a Claude Ship admin set to **Manual**. A pull request still has to be eligible, and you need a connected GitHub account to change the setting.